**Getting a newer Claude Code when a package manager installed it**

A copy of Claude Code that came from a package manager stays at its version by default until you upgrade it yourself. This holds for apt, dnf, apk, WinGet, and Homebrew, unlike native installations, which update automatically. WinGet users upgrade with `winget upgrade Anthropic.ClaudeCode`. Homebrew users name their own cask: `brew upgrade claude-code` if they installed `claude-code`, and `brew upgrade claude-code@latest` if they installed `claude-code@latest`.